**What to say after 120 seconds with nothing new**

An application using async tools on the Claude Messages API held a pause for 120 whole seconds, has no late result, and a job is still going. The wording that Anthropic recommends is `No news. The wait ended after 120 seconds.`, with `0` as the number when there was no hold. Had the message included a late result, whether running or final, the text would be `A result arrived.` With no late result and nothing left running, it would be `No call is running.` These strings, unchecked by the API, form the `content` of the `wait` answer.